Tomasz handles the software for a boutique fitness studio whose coaches use Fysigo. The owner has asked him for a short note on what actually arrives when a coach adds the matching plugin to Claude, and where it connects.

He can take the answer from the "What's included" part of the Fysigo plugin's page in the Claude marketplace, which shows two components. The first is named Fysigo and is the connector; its entry reads "Connects to app.fysigo.com." The second is named `fysigo-mcp`, and its description says it is for running a Fysigo coaching practice through the Fysigo MCP server. For his note, Tomasz writes down both names along with the address app.fysigo.com, and he adds that the plugin is marked "18+ only."